Code Modernization is a plugin listed in the Claude marketplace on claude.com. Its listing describes it as guided modernization for any legacy codebase, meaning that the plugin takes a user through the work of updating old software in a defined sequence. The examples of legacy code that the listing names are COBOL, legacy Java/C++ and monolith web apps.